The clinical-trial-protocol skill from Anthropic's anthropics/life-sciences repository lists four sensitivity analyses for the primary endpoint: per-protocol, complete case, alternative missing data methods and unadjusted. The primary endpoint receives no multiplicity adjustment, although multiple primary endpoints need a specified adjustment method or hierarchical testing order. The 2–5 secondary endpoints are analyzed in the Intent-to-Treat (ITT) population, and their multiplicity strategy is hierarchical testing, Bonferroni/Holm adjustment, or no adjustment with the analyses treated as exploratory.